A social media manager has a selfie of her presenter and two photos of a new sneaker, one from the side and one from above. She needs a vertical still of the presenter holding that exact shoe.

The QuickDesign skill (anthropics/claude-plugins-community repository) gives a multi-reference image edit for this, using the nano-banana-2 model. Reference photos are labeled in the order passed: the avatar, meaning the presenter's photo, is `@Image1` and supplies identity; the side photo is `@Image2`, the product hero; the top photo is `@Image3`, the product detail.

```bash
quickdesign image generate \
  --model nano-banana-2 \
  --reference-image /path/to/avatar.jpg \
  --reference-image /path/to/product-side.jpg \
  --reference-image /path/to/product-top.jpg \
  --aspect-ratio 9:16 \
  --resolution 2K \
  --prompt "@Image1 holds a sneaker matching @Image2 exactly (replicate the stitching pattern visible in @Image3)..." \
  -o ./edit.png --wait
```

Each product angle carries information the other lacks, which is why both go in. The result is written to `./edit.png`.